On the first Monday of each month, the administrator of a cardiology group clicks through Medicare web pages looking for anything that has changed. He is never sure he has caught it all.

Policy monitoring is one of the jobs the CMS Coverage connector in Claude is meant for. Compliance officers and healthcare administrators use it to follow Medicare Part B coverage changes, including recent updates to Local Coverage Determinations (LCDs), new National Coverage Determinations (NCDs) and proposed LCDs. He can open with "What Medicare coverage policies have changed in the last 30 days?" and narrow down with "Have there been any new NCDs published for cardiovascular procedures this quarter?" or "Show me recent LCD updates for my Medicare contractor". Changes to Part D formularies or Part A inpatient coverage fall outside the connector.